Which host and credential a compliance client uses is settled by the kind of organization it serves. Holders of an Admin API key or a Compliance Access Key target `https://api.anthropic.com` and pass the key through the `x-api-key` header. Claude Platform on AWS and Claude Models on Google Cloud (Anthropic managed) organizations use their platform's credentials and base URL instead. In all cases the request takes an `anthropic-version` header, such as the one below, and a path under `/v1/compliance/*`, the home of the Compliance API.

```
anthropic-version: 2026-10-21
```